`getItems()` and `pagingEachItem()` are the two ways to loop over a list response in the Anthropic PHP SDK for the Claude API. The first yields only the items on the current page. The second makes additional network requests and yields items from all pages, including the current page and those after it.

```php
$client = new Client();

$page = $client->beta->messages->batches->list(limit: 20);

// current page only
foreach ($page->getItems() as $item) {
    echo $item->id, PHP_EOL;
}

// current page and all later pages
foreach ($page->pagingEachItem() as $item) {
    echo $item->id, PHP_EOL;
}
```